`client.Beta.MemoryStores.Memories.Get`, `Update` and `Delete` are beta methods of the Anthropic Go SDK that act on one memory in a memory store. They send GET, POST and DELETE respectively to /v1/memory_stores/{memory_store_id}/memories/{memory_id}. `Get` and `Update` return `*anthropic.BetaManagedAgentsMemory`, as does `New`, the method that creates a memory. `Delete` has a different result type, `*anthropic.BetaManagedAgentsDeletedMemory`.

```go
client.Beta.MemoryStores.Memories.Get(ctx context.Context, memoryID string, params anthropic.BetaMemoryStoreMemoryGetParams) (*anthropic.BetaManagedAgentsMemory, error)

client.Beta.MemoryStores.Memories.Update(ctx context.Context, memoryID string, params anthropic.BetaMemoryStoreMemoryUpdateParams) (*anthropic.BetaManagedAgentsMemory, error)

client.Beta.MemoryStores.Memories.Delete(ctx context.Context, memoryID string, params anthropic.BetaMemoryStoreMemoryDeleteParams) (*anthropic.BetaManagedAgentsDeletedMemory, error)
```